Similarweb's plugin for Claude includes six tools whose names concern website traffic and ranking. They are get-websites-traffic-and-engagement, get-websites-traffic-sources, get-websites-website-rank, get-websites-referrals-agg, get-websites-similar-sites-agg and get-websites-top-sites-by-category-agg. All six appear among the 22 tools on the plugin's Claude marketplace listing and begin with "get-websites-". The last three also end in "-agg", while the first three do not.